"Would three models together give us more quality per dollar than one?" asks the owner of a Claude-powered tool that drafts grant proposals for small nonprofits. She assumes that specialization must be the efficient arrangement.

The measurements point the other way. On representative benchmark evals, every comparison had the same result: a single strong model, set to the right effort level, beat every multi-model team shape on the cost-score plane, the chart that plots what a configuration costs against the score it earns. Her default candidate should therefore be one strong Claude model with its effort tuned.

Those results describe the shape to expect and do not replace her own numbers. Grant drafting is not one fixed benchmark, so she re-measures on her app's eval before treating the single-model configuration as settled.